"We don't host any models ourselves, so does the supply chain advice even apply to us?" The question comes from the IT lead at a small architecture firm, where every AI feature calls an outside provider.

It still applies, in a different form. In its phase on managing supply chain risks, Anthropic's "Zero Trust for AI Agents" guide advises organizations that are not running local large language models (LLMs) to consider where they are getting their services. The guide's general reasoning is that threats can be introduced at any time when devices, services and applications can be tampered with between source and consumer.

On this point the guide states that Anthropic was one of the first AI companies to achieve the ISO 42001 certification for responsible AI. The IT lead's task is to look at who supplies each AI service the firm uses.